**Role mix-up after importing transcripts**

*Terse version: imported saved chats, roles got reassigned, Claude API returns this. Fix?*

```text
messages.{i}.content: thinking blocks may only be in `assistant` messages
```

One of your `user` messages now contains a thinking block. The Claude API accepts thinking blocks only in `assistant` messages and rejects any other placement with a 400 `invalid_request_error`.

Find the message, then move the block back to the assistant message that it came from. The goal is each assistant turn exactly as the response returned it, so put the block in its original position and leave its signature untouched. Reordering or editing blocks during the repair leads to a separate error that says thinking blocks were modified.